`clear_at_least` can stop `clear_tool_uses_20250919` from running even after the prompt has exceeded `trigger`. In Claude API context editing (beta header `context-management-2025-06-27`), this option names the minimum number of tokens that tool result clearing must remove, and the strategy isn't applied when that amount can't be reached. It has no default value. Its use is deciding whether clearing justifies breaking the prompt cache. With this Python edit, a prompt over 30,000 tokens keeps its tool results if fewer than 5,000 tokens could be cleared:

```python
{
    "type": "clear_tool_uses_20250919",
    "trigger": {"type": "input_tokens", "value": 30000},
    "clear_at_least": {"type": "input_tokens", "value": 5000},
}
```